**Our dashboard shows "no active scripts" whenever the idle reason is `retries_exhausted`. Safe shortcut?**

It will be wrong in some cases. In Claude Managed Agents (beta) sessions with async tools, an idle event commonly carries a stop's own reason, such as `retries_exhausted`, when no script is open. An exception arises when an `exhausted` error (a `session.error` with a `retry_status` of type `exhausted`) from outside a model request comes as a thread starts to run again.

If that happens after you answered the last call waiting on you, or after the server resumed its work on a `running` thread, the idle event says `retries_exhausted` while scripts are still open. They stay that way only until the thread next runs, when the server ends them all.